Keel, a Claude plugin for building and backtesting Hyperliquid crypto perpetual futures strategies, carries a disclaimer in its Claude marketplace listing. It reads: "Keel measures the strategies you design. It does not give investment advice or recommendations, and backtest results do not predict future returns." A backtest here is a run of a strategy on real Hyperliquid history with fees and slippage.